Tomás administers the Claude apps gateway at a game studio and is partway through a Claude Desktop rollout. To learn whether the app is actually picking up its configuration, he has been messaging people one by one and keeping a spreadsheet of replies.

The gateway's audit log already holds that answer. Each time Claude Desktop requests `/user/bootstrap`, the endpoint from which it fetches its configuration, the gateway records the request under one of two names: `desktop_bootstrap.serve` or `desktop_bootstrap.denied`. Tomás can search the log for those two names and compare served requests with refused ones.

If he finds `desktop_bootstrap.denied` entries, one thing to check is the opt-in. The endpoint returns 404 unless the policy matching the user carries a `desktop` key, and an empty `desktop: {}` qualifies. The endpoint also requires Claude Code v2.1.203 or later on the gateway server.